Tomás administers Claude Desktop for an engineering firm. Staff may bring over their past conversations, but only from the firm's own Claude.ai organization, and so far he has relied on an email asking them not to use personal accounts.

Claude Desktop v2.26454.0 (2026-10-06) added `allowedOrganizationUuids` to the managed `claudeAiImport` setting. It is a list of Claude.ai organization IDs. When it is set, users can import history only by signing in to Claude.ai, and only from a listed organization. Sign-ins to another organization or a personal account are refused, and importing from a file or from earlier sessions on the computer is turned off.

The list turns nothing on by itself and leaves `automatic3pImport` unaffected. Earlier releases ignore it and keep allowing the imports they allowed before, so Tomás must update every device to v2.26454.0 or later.